# Slow periods and queued work in Claude batch processing

High demand on the platform, or a heavy volume of your own requests, might slow the processing of batched Claude requests, and more of them may then hit the 24-hour expiry. Queued work is also capped directly, since rate limits cover the requests in a batch that await processing as well as the HTTP calls you make. Both behaviors belong to the Message Batches API.